A QA engineer named Diego is building a mock server so that his test suite can run offline. One test covers the step where the app asks the Claude API for a customer's enrollment link, and he needs a realistic success payload to return.

The step calls Create Action URL, `POST /v1/user_profiles/{user_profile_id}/action_urls`, with the body `{"action": {"type": "enroll_end_user"}}`. An example 200 response for that action is:

```json
{
  "expires_at": "2026-03-15T10:15:00Z",
  "type": "user_profile_action_url",
  "url": "https://platform.claude.com/user-profiles/enrollment/M3J0bGJxZ2ppMnptbnB1"
}
```

Diego can use this as his fixture. The `type` value is always `user_profile_action_url`, `expires_at` is the RFC 3339 time when the URL stops working, and `url` is the link that sends the end customer to the Verification Portal.